Each morning, product manager Tomás watches Claude scroll through his Slack window channel by channel to build a summary. The job takes a while, and now and then a click lands in the wrong place.

A Slack connector, meaning a direct integration between Claude and Slack, is the better fit. In Claude Cowork, connectors are the fastest and most reliable path, and Claude typically prioritizes the fastest method available. Pulling messages through a Slack connection takes seconds. Navigating Slack through the screen takes much longer and is more error-prone. What Tomás has been watching is computer use, the beta feature for Pro, Max, and Ultra plans in the Claude Desktop app, which Claude may turn to when it lacks a connector or tool. Connecting Slack, and where possible his other most-used tools such as Gmail or Google Drive, lets Claude take the direct route.